Grace drafted firewall rules for her self-hosted Claude Code machines. Her draft filtered only IPv4, exempted the runner process, and allowed everything on localhost, including a local caching name server.

That draft falls short of the runner egress rule, the outbound rule that limits runners behind the self-hosted Agent Proxy (public beta) to the proxy's address and port, with no DNS. The rule has to cover IPv4 and IPv6, and it must apply to the runner itself. Inbound connections to the runner need limits as well.

Loopback traffic is allowed, with an exception: the rule must not let through a local DNS resolver or any other local service that forwards traffic. Grace extends her rules to IPv6, removes the runner's exemption, restricts inbound access, and closes off the local resolver. A hosts entry supplies the proxy's address instead.